**The `anthropic-skills` row in Claude API plugin analytics**

`anthropic-skills` can appear as a `plugin_name` in results from the Claude API endpoint `GET /v1/organizations/analytics/plugins` (Get Plugin Usage). Usually it is not a plugin that members installed. The row collects use of skills that the Claude desktop app adds to some of the Cowork and Claude Code sessions it runs. Examples include Anthropic's built-in skills and skills enabled on a member's account.